An engineer who maintains her plant's assistant setup is reading through how supplier requests get prepared. She assumes that any check for sensitive technical drawings happens at the last moment, just before an email leaves, and wants to confirm the timing.

The timing is earlier than she assumed. In the `supplier-quote-request` skill of Anthropic's Claude for Manufacturing plugin, the restricted-data gate blocks before the request-for-quote (RFQ) package is assembled, rather than before it is sent. The skill's quick start lists it as a hard stop: "ITAR or export-controlled data blocks before assembly". It sits beside a second hard stop, the check of the drawing revision against the ERP item master, where a mismatch also blocks. Both stops belong to Step 2 of the workflow, and the skill directs Claude to read `reference/hard-stops.md`, which covers the two together.